**A teammate set our Claude API federation rule to `arn:aws:iam::123456789012:role/*`. He says it's safe because it names our own account. Is he right?**

It is much broader than he thinks. In a Workload Identity Federation rule, a `subject_prefix` of `arn:aws:iam::123456789012:role/*` matches all IAM roles in that AWS account. Any principal able to assume any one of those roles can obtain a federated Anthropic token.

Pin the full ARN of the role your workload runs as, and leave off the trailing `*`:

```
subject_prefix: "arn:aws:iam::<account>:role/<role-name>"
```

With the complete ARN and no wildcard, the other roles in the account no longer match the rule.